**I just finished building my first skill, and I was planning to send my colleague the folder as it is. That's how skills get handed over, right?**

Not under the process that the skill-creator skill describes. That skill, found in the financial-analysis plugin of Anthropic's anthropics/financial-services repository, makes packaging Step 5 of skill creation. Once development is complete, the skill must be packaged into a distributable .skill file, and that file is what gets shared with the user. Packaging comes after editing the skill (Step 4) and before iterating on it (Step 6). It is done with this script, which validates the skill first:

```bash
scripts/package_skill.py <path/to/skill-folder>
```